**Timeline: How Claude Code spread through DoorDash**

DoorDash co-founder and CTO Andy Fang traced this sequence in an Office Hours conversation with Boris Cherny, creator of Claude Code at Anthropic. The dates and assessments are Fang's.

**Sometime in 2025: introduction.** DoorDash brought in Claude Code and people began using it. The company worked closely with its IT security teams to create a special procurement and review process for AI tools. Fang's reason was speed: the industry and landscape were moving so fast that DoorDash wanted people to get access almost right away.

**Early on: watching who picked it up.** The initial mindset was to hand people the tools, see who the early adopters turned out to be, and learn what those people felt was working. DoorDash later promoted success cases, whether particular projects or individuals who had done well, and turned those people into advocates within their teams.

**Late 2025 or the beginning of 2026: the inflection point.** Fang said the true inflection point probably fell in this window. Since then, he said, DoorDash had seen a correlation between Claude Code adoption and the throughput of its teams.

**At the time of the conversation: widespread use.** Fang described Claude as widespread across the organization, used either through Claude Code or through Claude models within other harnesses. DoorDash was investing more in automation so that the extra throughput would be as frictionless as possible, including work on CI/CD (continuous integration and delivery) and AI code review agents built with Claude.

**The standing challenge.** With broad adoption and what Fang called "massive increases in throughput," he asked the entire team to use AI to get projects done in 3 to 5x less time. A project that would have taken 12 weeks the year before should take four weeks at most.